Everyone on the desk comes to one senior analyst to ask how he builds a model, and he keeps explaining it one person at a time. Anthropic's guide "The AI investment firm" describes a practice at leading firms that fits his problem: "write down methods as skills." Senior people write down how they build a model or clear a break as a skill, which the guide defines as "a set of instructions that Claude follows much like an employee would." The guide names two results of putting a method in writing. The whole team can work from the skill, and the firm can improve it over time. The analyst would write his modeling method out as such a set of instructions, and his colleagues could then work from that written version.